**Q: Can I borrow a published token-savings percentage for a stronger Claude tier and plug it into my cost model?**

Not as a fixed multiplier. Smarter Claude model tiers do spend fewer tokens per task, but how many fewer depends on the workload regime and on which pair of models is compared. The token economies measured so far are also single-draw readings. They tell you the direction of the effect, not its size. In an eval-driven cost search over model tier × effort, that directional evidence still counts: if it suggests a pricier tier could close its cost gap on your kind of workload, the tier stays in the grid, and your own eval measures the actual magnitude.